Accounts in a Tres Finance `upsertRule` input are objects with a `name`, a `value` and a `type`, whereas `rules.json` stores only the UUID. The gap is filled from `erp.allAccounts`, so `inventory_account: "uuid"` ends up in a form like this:

```json
"inventory": {"name": "Digital Assets", "value": "uuid", "type": "asset"}
```

Likewise `income`, `expense`, `fee`, `gain`, `loss` and `unrealizedGainLoss` are built from `income_account`, `expense_account`, `fee_account`, `gain_account`, `loss_account` and `unrealized_gain_loss_account`. The TRES Finance plugin's `tres-erp-rule-suggestions` skill specifies this account mapping.